**I'm an admin in our Claude Enterprise org but can't enable analytics access**

*I thought any admin could switch on the Analytics API. Who has to do it, and what should I ask them to click?*

Only the primary owner of a Claude Enterprise organization can turn on the Analytics API and create Analytics API keys. Send that person these steps:

1. Open the API settings page in claude.ai at https://claude.ai/admin-settings/api-access (**API** under **Organization settings**).
2. Turn on the **Analytics API** toggle.
3. In the **Keys** section, click **Create key**.
4. Name the key and select the `read:analytics` scope.
5. Click **Create**.
6. Copy the displayed secret and store it in your secrets manager.

The resulting key authenticates requests to the Claude Enterprise Analytics API.